Who bought whom, when, for how much, at what multiple and why: Anthropic's Market Researcher agent plugin records these points about a merger or acquisition in one table row. The buyer goes under Acquirer and the company bought under Target. Date holds the month and year as MMM YYYY, and Deal Value is written as $X.XB. Multiple comes fifth, and the sixth column, Rationale, carries the strategic logic. This layout is the M&A Transaction Table template in `references/schemas.md` of the competitive-analysis skill in anthropics/financial-services.